**Keeping organization plugins current after each push**

An engineer who maintains a plugin marketplace repository on github.com can have each push to the default branch trigger a fresh sync to the claude.ai organization. Nobody has to add a webhook in GitHub by hand, because Claude sets one up on the repository. To get this behavior, the Owner adding the marketplace through **Sync from GitHub** makes sure one option is on: **Sync automatically**.